**Accessible does not mean covered: the case of Claude Enterprise projects**

A member of a HIPAA-enabled Claude Enterprise organization might be able to open a project in a product other than chat. That access says nothing about Anthropic's Business Associate Agreement (BAA), which leaves such projects uncovered. Where the project lives decides its status: a project in chat is eligible, and a project anywhere else is not. The eligible feature is accordingly named "Projects (in chat)", and its coverage depends on the Primary Owner having accepted the BAA.